**Where is Circleback headed long term? Better meeting notes, or something bigger?**

Circleback's long-term vision goes beyond individual meeting notes to what Anthropic's case study calls organizational intelligence. The company, which builds its meeting intelligence platform on Claude, wants Circleback to become the default source of truth for organizations. Co-founder Ali Haghani explained the reasoning: "What people say in conversations represents the most current reality of what's happening in an organization—it's more up-to-date than anything written in documentation." The case study says that this philosophy, which ranks conversation ahead of written documentation for currency, drives Circleback's approach.